A build engineer added his company's git server as a domain entry for Claude Code self-hosted runners, yet cloning a repository over HTTPS still doesn't work. The host name is spelled correctly.

The methods on the entry are the thing to look at. Behind the self-hosted Agent Proxy (public beta), a runner that doesn't use Anthropic-managed git needs every git host it clones from over HTTPS to be allowed in the Claude Tag bundle that applies to its sessions. A newly created domain entry stays **Read-only** until someone changes its methods, while `git clone` needs `POST`.

He edits the entry's methods so that `POST` is allowed. He doesn't open everything, because an entry should allow only the methods that sessions need.